"When do I stop and call someone?" asks a junior developer who is taking over the rollout of a moving company's quote chatbot. The chatbot is headed for a new workspace on Claude Models on Google Cloud (Anthropic managed) that has Enterprise Frontier Safeguards (EFS, in beta) turned on.

The EFS setup check has two outcomes that send him to the company's Anthropic account team before any real traffic flows:

1. **The bucket is already in use.** The check normally looks for new objects in the bucket after test requests. When another workspace already sends data there, new objects don't show that this workspace's change took effect.
2. **The Console doesn't confirm the bucket.** On the Claude Console's Workspaces page, the selected workspace's **Cases, transcripts** entry under **Data retention** is missing or shows anything other than the company's bucket.

In both cases, real quote requests wait for that conversation.